**Where do the official schemas for the Allotrope Simple Model actually live?**

They are on GitLab, at https://gitlab.com/allotrope-public/asm/-/tree/main/json-schemas/adm. That is the address given by the ASM schema overview, a reference file in the instrument-data-to-allotrope skill of Anthropic's bio-research plugin (GitHub repository anthropics/knowledge-work-plugins). The Allotrope Simple Model, or ASM, is a JSON-based standard for representing laboratory instrument data with semantic consistency. Its schemas sit in the `allotrope-public/asm` project, in the `json-schemas/adm` directory on the `main` branch. The overview counts 65 technique schemas in that official repository, among them cell-counting, spectrophotometry and plate-reader.